**Q: Zoom plugin, new user plus meeting. I need the webhooks skill for that chain, right?**

No, it is optional. The "User and Meeting Creation Chain" guide in the Zoom plugin for Claude (anthropics/knowledge-work-plugins, `partner-built/zoom-plugin`) lists two ordered steps, and both use the same skill. Step 1 uses `zoom-rest-api` to create the user account, and step 2 uses `zoom-rest-api` again to create the meeting for that user.

The `webhooks` skill appears in the guide's list without an order number, marked optional. Its purpose there is to receive the user activation event, which tells your code that the new Zoom user has become active. The guide also offers polling and the `autoCreate` action as other ways to handle activation.